**Trimming `output_config` from the Claude Code side**

When a `400` naming `output_config` comes back through an LLM gateway, developers can make Claude Code send less in that field, which holds effort, structured-output format and task budget settings. To drop the format and task budget together while effort keeps being sent, the variable is:

```bash
CLAUDE_CODE_DISABLE_EXPERIMENTAL_BETAS=1
```

To drop the format alone, on v2.1.288 or later, the narrower choice is:

```bash
CLAUDE_CODE_DISABLE_STRUCTURED_OUTPUTS=1
```